`CMA_MAIL__FROM` is the environment variable for `mail.from`, the address that emails from a self-hosted Claude Managed Agents server come from. The setting is required and has no default. It can't include a display name, so it holds the address alone. On Docker Compose and Kubernetes, it goes in the settings file beside the other two required email settings:

```yaml
mail:
  host: smtp.example.com
  from: cma-server@example.com
  recipients:
    - alerts@example.com
```